`.zip` and `.plugin` are the two archive types that `files[]` accepts on `POST /v1/organizations/plugins` in the Claude Enterprise Plugins API, with one archive per request. The alternative is one part for each file, where the part's file name gives the path inside the plugin, for example `.claude-plugin/plugin.json`. A manifest that arrives named just `plugin.json` is not found. If your client has no way to set the path on a part, send the archive.